**My trip-planning chatbot on Bedrock has a multi-turn history I'd like condensed. What does the whole Python call look like?**

Use compaction on demand, a beta that summarizes a conversation. On Amazon Bedrock's `bedrock-runtime` endpoint, first install the last major Anthropic SDK version before API version `2026-10-21` with `pip install -U "anthropic[bedrock]<2"`. Then call the beta namespace, here with Claude Opus 4.6:

```python
from anthropic import AnthropicBedrock

client = AnthropicBedrock(aws_region="us-west-2")

response = client.beta.messages.create(
    model="global.anthropic.claude-opus-4-6-v1",
    max_tokens=16000,
    betas=["compact-2026-09-04"],
    messages=[
        {"role": "user", "content": "Suggest two cities for a week in Portugal."},
        {"role": "assistant", "content": "Lisbon and Porto."},
        {"role": "user", "content": "Now split the seven days between them."},
    ],
    compaction={"type": "summarize"},
)
print(response.stop_reason)
```

`betas` names the beta and is sent in the request body, while `compaction` asks for the summary. The result exposes `response.stop_reason`.